**Troubleshooting: `url_sources` is null in a Managed Agents `web_fetch` config**

*Symptom.* You created an agent with the Claude Managed Agents beta (`POST /v1/agents`, header `anthropic-beta: managed-agents-2026-04-01`). In the response, the `web_fetch` entry in the `configs` array of the `agent_toolset_20260401` tool shows `"url_sources": null`, and you wonder whether the tool has been cut off from all URLs.

*Explanation.* It has not. The `url_sources` field states which sources contribute URLs that the tool may fetch. Null means the field was not set, and an unset value allows every source. When the field has a value, the response always gives it as an object.

*Related symptom.* The object is present, but its members are null:

```json
"url_sources": {
  "client_tool_results": null,
  "server_tool_results": null,
  "user_input": null
}
```

Each null again means "not set", and each is permissive:

- With `client_tool_results` null, the results of every custom tool contribute fetchable URLs.
- With `server_tool_results` null, results from both `web_search` and `web_fetch` contribute them.
- With `user_input` null, URLs in the text of user messages may be fetched.

*What else to check.* The same `web_fetch` entry has a boolean `enabled` and a `permission_policy`. It may also carry `allowed_domains` and `blocked_domains`, each an array of strings, and `max_content_tokens`, an int32 number or null. Those last three fields are optional, so a response that omits them is still well formed.